**Experienced with stats, new to LLM evals: which variance component do my rep-based CIs miss when a prompt builds the thing under test?**

They miss the between-build component. Suppose each prompt variant in a hill-climb on your Claude app generates one memory store, and every rep (a repeated eval run) reads that same store. The reps and their confidence intervals then describe only the noise of scoring a fixed build. The generation step has its own run-to-run variance, and you drew just one sample of it per variant. No gate in the loop can see that term, and it can be the larger of the two. To estimate it, rebuild the baseline artifact two or three times from an unchanged prompt and score each build identically.